**Can I get a live, minute-by-minute feed of Claude Code activity from the Claude Code Analytics API?**

That isn't what it was launched to provide. The Claude Code Analytics API, released on September 10, 2025, gave organizations programmatic access to Claude Code usage metrics that were aggregated daily. Plan around day-level figures rather than a real-time stream. The daily metrics included three kinds of data: productivity metrics, tool usage statistics, and cost data. A job that pulls each day's numbers into your own reporting system matches how the API was described at launch.